**Are `document` blocks in the Claude Messages API PDF-only? I have a mix of CSVs, Markdown notes, Word files and Excel sheets.**

They accept plain text too. Files such as .txt, .csv, and .md work directly in a `document` content block: upload each one to the Files API with the MIME type `text/plain`, then reference it by the `file_id` of the upload. That covers your CSVs and Markdown notes.

Word and Excel files are different. Binary formats such as .docx and .xlsx are not supported in document blocks, so convert them to text or PDF before sending. Also confirm that your platform offers `file_id` sources, because the available source kinds depend on the platform.